**I ran Get-AppxPackage before switching a shared Windows PC to the offline Claude Desktop package, and it lists two installed packages. Which one do I delete?**

Neither. When more than one Claude Desktop package is installed, have each user sign out of Windows, sign back in, start Claude Desktop, and select **☰ > File > Exit**. Then list the packages again in an elevated Windows PowerShell session:

```powershell
Get-AppxPackage -AllUsers -Name Claude
Get-AppxProvisionedPackage -Online | Where-Object DisplayName -eq 'Claude'
```

Replacing the standard package with the offline package for Claude Desktop on third-party (3P) covers one installed package that is either provisioned with an older `Version` or has the same `Version`. If you still see more than one, or anything else, remove nothing and contact your Anthropic representative.